`zoom_events_reports:read` and `zoom_events_reports:read:admin` are the Zoom classic OAuth scopes for viewing Zoom Events reports. The classic scopes reference of the Zoom plugin, in Anthropic's knowledge-work-plugins repository, associates six APIs with each: Get session attendance report, Get custom report, Get chat transcripts report, Get event survey report, Get event attendance (Live or Lobby) report, and Get event registrations report.